**Controlling what websites reach from the built-in browser (Claude Desktop, 3P)**

An https page in Claude Desktop's built-in browser (`builtinBrowserEnabled`) may try to contact two kinds of local target: a device on the network or an app on the same computer. Devices can be blocked with `builtinBrowserBlockedDomains`; local apps can't be blocked that way. On a site's first attempt at either kind, the person is asked to allow it or not. In third-party (3P) deployments, this arrived on 2026-10-29 in v4.4212.0 as the per-site "Local network access" setting.